**Handover memo: our Python tool execution service**

You're inheriting the service that runs tool calls for our self-hosted environment in Claude Managed Agents, which is in beta (header `managed-agents-2026-04-01`). Work items are already claimed when they reach this service, so it uses the session tool runner, `client.beta.sessions.events.tool_runner()`, which runs the tool calls of a single session.

The runner expects a tool list in its `tools` argument, and building it is our job. These lines do it, with `client` as the SDK client and `work` as the claimed work item:

```python
from anthropic.lib.tools.agent_toolset import (
    AgentToolContext,
    beta_agent_toolset_20260401,
)

async with AgentToolContext(
    workdir="/workspace", client=client, session_id=work.data.id
) as env:
    # skills downloaded to /workspace/skills/<name>/
    tools = beta_agent_toolset_20260401(env)
```

`AgentToolContext` is opened with `async with`, and the toolset call sits inside the block. The object bound to `env` is the execution context for tool calls: it determines the working directory and the path policy, and it can fetch the session's skills. Given our `workdir`, each skill ends up in `/workspace/skills/<name>/`.

You'll probably get two kinds of requests about paths:

- **"The agent needs a directory outside `/workspace`."** Add it to the context's `allowed_roots` option, which extends the reach of `read`, `write`, `edit`, `glob` and `grep` beyond the working directory.
- **"The agent shouldn't edit this directory."** Add it to `read_only_roots`, and `write` and `edit` will refuse paths under it.

When you answer the second kind, tell the requester that both options govern the file tools only. They are not a sandbox, and `bash` is unaffected by them.

If the service is ever rewritten, the toolset function is `betaAgentToolset20260401(ctx)` in TypeScript and `agenttoolset.BetaAgentToolset20260401(env)` in Go, where the runner's list field is `Tools`.